**Why users install `.mcpb` files themselves**

After a developer packs a local MCP server into an `.mcpb` file, the people who want it perform the installation in Claude Desktop on their own. Submitting the file for a listing is not an option, because the Claude directory has stopped taking MCP Bundle (MCPB) submissions. The directory's desktop extension listings are deprecated.